Sharing your own certificate authority (CA) between clusters preserves room for a CA replacement on a Claude Enterprise MCP tunnel. The tunnel's maximum is two CAs, and every install of the tunnel stack that uses a setup token adds one, so two such clusters would use up the limit. With a single CA shared by the clusters, one place stays free. On Helm, the `tunnel-ca` Secret holds your own CA. Revoking a CA makes requests fail immediately on any install that still uses it, until an Owner adds it again or you replace it.